# Models and their capabilities in the Anthropic C# SDK, September to October 2026

A model ID is the string that names a Claude model in a request. The Anthropic C# SDK gained three of them within about two weeks: `claude-opus-5-5` in version 12.50.0 (2026-09-22), `claude-sonnet-5-5` in version 12.51.0 (2026-09-28) and `claude-haiku-5-5` in version 12.54.0 (2026-10-07).

The release that brought `claude-haiku-5-5` also widened what the SDK can read about models. Version 12.54.0 added lifecycle stage fields to `/v1/models`, along with a filter on lifecycle stage. Model objects gained a `line` field. Model capabilities, the description of what a model supports, gained entries for web search support and code execution support.

Thinking types changed in two places, on different dates. The `between_tools` thinking type itself was added in version 12.51.0. The thinking types listed inside model capabilities were extended later: `disabled` joined them in version 12.54.0, and `between_tools` followed in version 12.58.0 (2026-10-15). From 12.51.0 through 12.57.0, the SDK therefore had the `between_tools` type without the matching entry in model capabilities.

Version 12.58.0 made one more addition, this time to Messages. It introduced the `speed` parameter and the `usage.speed` field.

For a C# project that wants all of these additions, 12.58.0 is the earliest release that has them. A project that needs only the three model IDs and the lifecycle stage filter is covered by 12.54.0.